Kofi handles IT for an animal rescue network. Colleagues are already asking him for Claude logins, and he wants to know what to configure before letting anyone in.

His work belongs to Foundation, the first of four phases in the Claude for nonprofits admin guide, which deals with technical setup and access. Two recommended actions apply to him. The first is completing user management and technical configuration. That means SSO (single sign-on), with SCIM added on Enterprise plans. The second is setting the organization's policies for data retention and for sharing.

If the rescue network is on an Enterprise plan, Kofi sets up both SSO and SCIM; otherwise his configuration task is SSO. Anthropic's getting started guides cover SSO, user management and technical configuration, and the Claude help center is the place to bookmark for technical support.